An escape-room design studio generates puzzle specs with `claude-fable-5` and feeds them to a prop-control program that expects fixed fields. Before trying a newer Fable model or a Mythos one, the developer wants to be sure that schema-shaped JSON remains available.

The feature in question is structured outputs, which makes Claude's response follow a JSON schema and has stable status. Seven models across the two families support it.

On the Fable side they are `claude-fable-5-2`, `claude-fable-5-1` and `claude-fable-5`. On the Mythos side they are `claude-mythos-5-2`, `claude-mythos-5-1`, `claude-mythos-5` and `claude-mythos-preview`.

The studio's current model is among them, and so is `claude-fable-5-2`, so a move between those two keeps structured outputs available. An experiment with `claude-mythos-5-2` or `claude-mythos-preview` also stays within the supported set.